Five pieces of information describe a mounted repo when a code-review session is created with cURL in Claude Managed Agents (beta `managed-agents-2026-04-01`). The repo's address goes in `url` (`https://github.com/owner/repo`). The directory where it is mounted goes in `mount_path` (`/workspace/repo`). The token goes in `authorization_token` (`ghp_...`), and the branch goes in `checkout`, written `{"type": "branch", "name": "feature-branch"}`. The remaining field says what kind of resource the object is: `"type": "github_repository"`. The finished object is placed in the `resources` array of the `POST /v1/sessions` body.